**`id` in `DeletedMessageBatch` (deprecated)**

`id` is a string field of `DeletedMessageBatch`, the object that the Claude API returns when a Message Batch is deleted. It holds the ID of the Message Batch, but it is deprecated: use `message_batch_id` instead. The two fields always have the same value, as this response shows:

```json
{
  "id": "msgbatch_013Zva2CMHLNnXjNJJKqJ2EF",
  "message_batch_id": "msgbatch_013Zva2CMHLNnXjNJJKqJ2EF",
  "type": "message_batch_deleted"
}
```